Confirming that a new flow really landed in a commerce agent takes three checks. First, the flow's name shows up in the static prompt's skill index (`SkillRegistry.names`, or whatever a port uses in its place). Second, the changed backend passes the linter and any type checker the project has, with the registry and executor included on a port. Third, the new eval cases load in the project's harness or, at minimum, parse as JSON. Claude runs these in the Verify step of `/add-commerce-flow`, a commerce-builder Claude Code plugin command from anthropics/commerce-agents.